**Porting a Python event filter to Go and a shell script**

*Our Python tool lists Claude Managed Agents session events with `types=[...]`. A teammate is rewriting it in Go, and I want a CLI one-liner as well. I figured the flag would be `--types`. Right?*

Not quite: the CLI flag is singular, `--type`. The filter that restricts a session's event list to particular event types has a different spelling depending on how you call the Managed Agents beta API:

- Python SDK: `types`
- curl: `types[]`, with the square brackets
- CLI: `--type`
- C# and Go SDKs: `Types`, capitalized

Your teammate's Go version therefore uses `Types`. In every form the values are event type strings, such as `agent.tool_use` or `agent.tool_result`, and the result contains only events of the types you passed.